A finance operations analyst builds a monthly table of who gained, changed or lost a paid place in the company's Claude organization. Her import script flags several rows as corrupt because one of two values is empty.

Those rows are valid. They come from `claude_user_seat_tier_updated`, the Compliance API activity recorded when an organization member's seat tier changes:

```
GET /v1/compliance/activities?activity_types[]=claude_user_seat_tier_updated
```

The activity carries `previous_seat_tier` and `current_seat_tier`, and a null in either has a defined meaning. When `previous_seat_tier` is null, the member had no seat assigned before this change. When `current_seat_tier` is null, the seat was removed. Rather than discarding such rows, the script can sort them into newly assigned seats and removed seats, leaving rows with both values as moves between tiers.